**A conversation between two engineers about a startup's ticket classifier**

**Priya:** I assumed we'd train a traditional machine learning classifier for support tickets. Why are you proposing the Claude API?

**Tomás:** Start with data. We have about forty labeled tickets. Traditional ML needs massive labeled datasets. Claude is pre-trained and can classify tickets effectively from a few dozen labeled examples, so data preparation takes significantly less time and money.

**Priya:** We could pay for more labeling.

**Tomás:** We could, but we ship a new product line next quarter and the categories will shift. Once a traditional ML approach is established, changing it is laborious and takes a lot of data. Claude adapts to new classes or changed class definitions without extensive relabeling.

**Priya:** What about the way our support lead describes the queues? She never gives me keywords. She says things like "anything where the customer can't finish setting up the product."

**Tomás:** That's a class defined by a condition rather than by examples, and applying that kind of underlying rule is something Claude excels at. Traditional approaches often lean on bag-of-words models or simple pattern matching. Rules based on semantic understanding point toward an LLM.

**Priya:** She'll also want to know why a ticket went where it did.

**Tomás:** Many traditional ML models offer little insight into their decisions. Claude can give a short explanation for each classification. That helps her team trust the automation and adjust it when needed.

**Priya:** Then let's draft the classification prompt for Claude.